**I switched everything to `"ttl": "1h"` thinking longer is always better. Our Claude system prompt is used every 30 seconds all day. Good move?**

For that prompt, no. A prompt sent at a regular cadence of more than once every 5 minutes belongs on the default 5-minute prompt cache, which keeps refreshing at no additional charge while it is being used. The 1-hour duration comes at additional cost and is meant for longer gaps between uses.

You didn't gain speed either. Both durations behave the same with respect to latency, and the improved time-to-first-token that you generally see on long documents comes with either one. Removing the `ttl` field restores the default:

```json
"cache_control": {"type": "ephemeral"}
```